The clinical-note-extract skill is part of the healthcare plugin in Anthropic's anthropics/healthcare GitHub repository, and its SKILL.md gives its name as `clinical-note-extract-skill`. It turns clinical notes into structured data according to a schema that the user defines. Every extracted value comes with a span citation, meaning the verbatim passage of the note that supports it. When a note lacks a requested variable, the skill records an explicit null for that field.